"Shipping is slow" is all a release manager hears, and he can't tell whether automated checks, approvals or the release itself are responsible. Anthropic's "The path to an AI-native SDLC" (December 17, 2026) splits Deploy into three measurements for finding bottlenecks. CI runs from CI triggered to final result, including queue time and reruns, using CI history. Review runs from PR ready for review to required approvals complete, using PR history. Release runs from PR merged to live in production, using PR history and deployment logs. The Maintain stage is measured separately, from problem detected to fix live in production, using the incident tracker and deployment logs. With data from the last one to three months, the manager can compare these waits with the other stages and identify the longest.